**nftables on a Claude Code runner VM**

nftables applies the runner egress rule on the VM itself for self-hosted Claude Code runners that run directly on VMs behind the Agent Proxy (public beta). That rule limits the runner's user to the proxy's address and port. nftables is the second layer behind a network firewall, or the only layer if you have none. A cloud's firewall can leave the cloud's own DNS resolver and metadata server open. Also block the `smc` and `rxrpc` kernel modules, and turn off Multipath TCP and the kernel's own DNS lookups.